# Reply to an access request: Safety Cases for one regional team

**Request:** Let the reviewers of one regional team see and answer Safety Cases for their own workspace on Claude Platform on AWS.

**Outcome:** The request cannot be granted as scoped.

The Safety Cases API is the interface for reviewing messages that automated safety monitoring flagged. Its IAM actions are account-scoped and take `Resource: "*"`. They cannot be limited to one workspace or one region, so a reviewer who receives them gets the same access across the whole organization. Approval depends on trusting the reviewers with all of the organization's Safety Cases and flagged messages.

A grant can still be narrowed by action. The four options are:

1. `RevealAccountComplianceReviewCases`, for `GET /v1/compliance/review/cases` and `GET /v1/compliance/review/cases/{id}`.
2. `RevealAccountComplianceReviewNotices`, for `GET /v1/compliance/review/notices`.
3. `RevealAccountComplianceReviewItem`, for `GET /v1/compliance/review/items/{id}`. Reading the prompts and responses of flagged messages is authorized by this action and by no other of the four.
4. `RespondToAccountComplianceReviewCase`, for `POST /v1/compliance/review/cases/{id}/respond`. A response closes the case.

If the team only has to see cases and notices, the statement below omits both message content and the ability to close a case. It remains organization-wide.

```json
{
  "Effect": "Allow",
  "Action": [
    "aws-external-anthropic:RevealAccountComplianceReviewCases",
    "aws-external-anthropic:RevealAccountComplianceReviewNotices"
  ],
  "Resource": "*"
}
```

Please resubmit with the actions needed and the names of reviewers approved for organization-wide access.